**Why is the host's cloud role a risk for Files API storage?**

*A colleague rejected my Docker Compose config for self-hosted Claude Managed Agents because the Files API bucket relies on the host's cloud role. I thought host roles were the safer choice, since there's no key to manage. What am I missing?*

The danger comes from the code that runs inside agent sessions. On Docker Compose, that code could take the host's cloud role. If the role has access to the bucket that holds your Files API contents, the session's code could then reach every file in it. Your colleague is right: give the bucket a separate credential and pass it to the server. This applies to the Files API preview on self-hosted servers when Docker Compose is paired with a bucket.